**Asana's `audit_log_events` endpoint**

`GET /workspaces/{workspace_gid}/audit_log_events` returns an organization's audit trail in the Asana REST API, and it is an Enterprise feature. The asana-api skill in Anthropic's claude-tag-plugins repository lists six parameters for it: `start_at`, `end_at`, `event_type`, `actor_type`, `actor_gid` and `resource_gid`. The endpoint streams through `next_page`, the response field used for paging, and does so even when the results are momentarily empty.